**Q: When Claude builds an agent through Vapi MCP, how does it find out the way Vapi wants things done?**

The Vapi MCP connector in the Claude marketplace gives Claude two ways to draw on Vapi's own guidance. Claude can search Vapi's documentation through Vapi's docs provider, and it can load Vapi's best-practice skills. The listing groups these under "Get answers" and gives the purpose as having Claude build voice agents the way Vapi recommends. Alongside the tools for assistants, calls, simulations and phone numbers, the connector's tool list includes `ask_vapi_docs`, `get_api_schema` and `get_connection_info`.